Before writing any mouse code, the operator of a 3D printing farm has a more basic gap to close. She wants Claude Opus 5.5 to prepare jobs in a desktop slicing program, and the container meant to host it has nowhere to draw a window.

Supplying a display is step one of implementing the computer use tool (`computer_toolset_20260801`) on the Claude API. The tool is a client toolset, so her application runs every call in an environment she controls, and Claude needs a screen there to see and act on. She has two routes: connect to a display that already exists, or create a virtual one. The usual choice for a virtual display is Xvfb, short for X Virtual Framebuffer, though a similar technology also works. With the slicer running on that display, she can move on to action handlers, tool-call processing and the agent loop.